Rebuilding the background, assumptions and failed attempts of a colleague's AI session was the job that fell to whoever took over a task at Firecrawl, Anthropic's case study says. Sessions were mostly visible to one person, across engineers' Claude Code work, teammates' individual Claude chats and a Claude-powered support-system bot built in January. Cofounder and Chief Growth Officer Eric Ciarla said colleagues saw only the answer or pull request that someone chose to share. This was the situation before the company began using Claude Tag, Anthropic's agent for team channels.